A typed codebase at a crossword-app studio turns incoming Claude security records into fixed enumerations and discards whatever does not fit. A second shortcut marks a change as automatic by comparing a service name with a hard-coded string.

Both shortcuts can break, because new values can appear in the fields of Claude Platform's Security posture activities. For activities from the Compliance API Activity Feed, the security information and event management (SIEM) system should keep those whose `control`, `action` or `status` value no rule lists. The risk is concrete: a new `action` value can record an acceptance, and a discarded activity never reaches the rule on `status == "accepted_risk"`.

For automatic changes, the studio tests `actor.type`, as the sample rules do with `actor.type != "system_actor"`, and stops relying on the value of `actor.service`.